Technicians at a regional water utility pull sensor readings through claude.ai, and the MCP server that supplies them is reachable from two data centers. The operations lead wants to shut one site out when it is retired next year without interrupting anyone. Her worry is that both sites were going to be configured with one copied credential.

In Claude Enterprise, a single MCP tunnel can run on several clusters or hosts, each with its own install of the tunnel stack. The recommended practice is a separate connect token for every install. When the old site is retired, an Owner finds its token by name on the tunnel's page and revokes it, and the remaining install stays connected.

A shared token adds work. It has to be kept while the departing install is removed, then replaced on the install that stays.